**Sorting attempts into paid and unpaid**

Whether a model's attempt at a Claude API request costs money depends on how far it got. An attempt that delivered the answer is paid for, and so is one that began writing and then declined. A decline that came before any output is charged only when it falls in the billed categories. An attempt that couldn't start is free, as is one passed over by sticky routing, which skips the first model on later turns. These four outcomes are the billing rules of server-side fallback, the beta feature for retrying refusals on another model.